**Design note: a multi-user coding assistant on the Python Agent SDK**

*Context.* The service runs Claude Code sessions for many users on several machines, reaches the API through a gateway configured in `ANTHROPIC_BASE_URL`, and closes sessions that appear dead.

```python
from claude_agent_sdk import ClaudeAgentOptions

options = ClaudeAgentOptions(
    system_prompt={
        "type": "preset",
        "preset": "claude_code",
        "exclude_dynamic_sections": True,
    },
    include_partial_messages=True,
)
```

*Decision 1: keep per-user context out of the system prompt.* We use Claude Code's preset prompt through `SystemPromptPreset` and enable its optional `exclude_dynamic_sections` flag. Details that vary by user, the auto memory location being one, then arrive in the first user message. The benefit is improved prompt-cache reuse across users and machines.

*Decision 2: leave `snapshot` unset.* A session records its system prompt on the first request and reuses it afterward. Passing `"snapshot": False` would rebuild the prompt for each request. We have no need for that today. If the need appears, the field is available on both `SystemPromptPreset` and `SystemPromptCustom`, the object form of a custom prompt, starting with `claude-agent-sdk` v0.2.153.

*Decision 3: treat pings as liveness.* Our gateway can hold a response open with keep-alive pings. During that time Claude Code's stream watchdog, which aborts requests whose body has stopped streaming, is waiting the response out. Because `include_partial_messages` is on, the host continues to get `ping` `StreamEvent` messages, and our dead-session check counts each one as activity. We require Claude Code v2.1.257 or later for this, since earlier versions stopped sending the frames 5 minutes after the last real stream event.